**Whose name goes on a change made on another office's behalf?**

Helen administers Claude for her whole agency. The owner of the field inspections organization is on leave, and a new inspector needs a different seat tier today. Helen wonders about two things before stepping in: whether her edit could land on some other office, and whether the record would show the absent owner as the person who made it.

Claude for Government settles both. A tenant administrator can open the organization admin portal for any organization in the tenant and act as that organization. All changes made while acting as an organization apply to that organization, so Helen's edit applies to field inspections once she is managing it.

The audit trail records the tenant administrator's own identity as the actor. When the owner returns, the entry for the change names Helen.